**My new action file in the email-agent demo doesn't show up. I assumed the file name becomes the action's ID and that exporting a handler is enough. What am I missing?**

Both assumptions are off. In the Actions Specification (v2) of the email-agent demo (anthropics/claude-agent-sdk-demos), the TypeScript `ActionsManager` keys each action template by `config.id`, not by file name, and it needs two exports: a `config` that has an `id`, and a `handler` that is a function.

```typescript
if (module.config?.id && typeof module.handler === "function") {
```

A file that fails this check is skipped with the warning "Invalid action template <filename>: missing config or handler". If the import itself throws, the error is logged with `console.error` and the remaining templates still load, so check the console for either message.